While cataloguing the tools her developers use, an IT coordinator reaches a Claude Code add-on that pauses risky shell commands. It sits in a GitHub repository under the anthropics account, so she is about to record it as vendor-supported software.

The entry should say otherwise. The add-on is the Blast Radius mod, and its README closes with this notice: "Shared as-is as part of claude-code-playground. Not an official Anthropic product; no support or maintenance is implied." It is offered as a small, complete example of a mod that pauses a tool call and asks the user to decide.

She lists Blast Radius as unofficial and as-is, with no implied support or maintenance from Anthropic. The notice refers readers to the root README and the LICENSE of the claude-code-playground repository, which she can read next.